**Our team's onboarding notes link to anthropic.com/learn. Now that Claude Academy exists, that link is dead and I have to replace it, right?**

The link is not dead. The address anthropic.com/learn now redirects to Claude Academy, so a teammate who follows it from your notes is sent on to the Academy. Claude Academy is the site where courses, tutorials and completion badges for learning Claude and AI are collected in one place on the web, and it is generally available. If you prefer that your notes point straight at the destination, the Academy's own address is academy.claude.com.